**Can't find a way to cap the Default Workspace**

*All our traffic on Claude Models on Google Cloud (Anthropic managed) goes through it. What am I missing?*

The Default Workspace is the one exception: every other workspace can have its own spend limit, but that one can't. To restrict its traffic, use **Monthly spend limit**, which covers the entire organization. Until it's set, that field shows your usage tier's cap, or **No limit set** for a tier without one.

Limits below your tier's cap are set in the Claude Console at `platform.claude.com/spending/spend-limits`. A limit requires at least one recipient for spend limit emails, and the Console asks for an address if none has been added yet.